**How to work through the second half of the Claude Academy course "AI Capabilities and Limitations"**

Suppose you have finished the Next Token Prediction and Knowledge topics of "AI Capabilities and Limitations", a course on Claude Academy (academy.claude.com), and you want to know what remains. These steps follow the course's listed order.

1. Open the lesson "Working Memory", then continue to "Try It Out: Working Memory". This repeats the pattern you saw in the first two topics, because every core topic in the course pairs a lesson named after the topic with a "Try It Out" lesson that follows it.
2. Do the same for the last core topic. Take "Steerability" first and "Try It Out: Steerability" after it.
3. Move to the section called "Putting it all together and next steps". It contains two lessons, and "When Properties Collide" is the first of them.
4. Take "Next Steps", the second lesson in that section. Despite its name, it is not the last item in the course.
5. Take the Course Quiz, which comes directly after "Next Steps". Claude Academy lists it at 8 minutes. It is the only quiz in the course, so you have not missed an earlier one in Next Token Prediction or Knowledge.
6. Continue to the completion badge, which is the item that follows the Course Quiz.

From this starting point, six lessons and one quiz stand between you and the completion badge in the course order.